API usage is the fourth plan type in the cost comparison of the Claude Code ROI guide, a document in the anthropics/claude-code-monitoring-guide repository. It has no fixed monthly price. The guide describes it as pay-per-token, with a monthly cost that varies by model, and lists it as best for custom integrations and batch processing. The other three plan types in the table are the subscriptions Claude Pro, Claude Max 5x and Claude Max 20x.